**To update an API connector in Zoom's Conference Room Connector API, I send a PUT to the connector's path, correct?**

Not quite. The update is a PATCH, and the Zoom plugin's reference in Anthropic's knowledge-work-plugins repository lists no PUT for API connectors. In the Zoom Conference Room Connector API, the create, read, update and delete calls are these:

```
GET    /crc/api_connectors                  GetListAPIConnectors
POST   /crc/api_connectors                  CreateAPIConnector
GET    /crc/api_connectors/{connectorId}    GetAPIConnector
PATCH  /crc/api_connectors/{connectorId}    UpdateAPIConnector
DELETE /crc/api_connectors/{connectorId}    DeleteAPIConnector
```

The collection path handles listing connectors (GET) and creating one (POST). Once you have a `connectorId`, the path with that ID retrieves, updates or removes a single connector. The right-hand column holds each operation ID.